**Q: I heard I won't have to describe my close report all over again next month if I use the close-month skill. Is that true?**

It's true. In Step 3 of the close-month skill in Anthropic's small-business plugin, the report definition is saved so that next month's close publishes the same pack without being described again. That step runs `report-builder`, the skill that packages and delivers the close. It takes the P&L narrative and packet from Step 1, the reconciliation step, along with the forecast from Step 2, and outputs one merged close packet. The chat summary comes first, and the workbook follows it.